Thirty days from receipt or generation is the window within which inputs and outputs are deleted on the backend, and an organization's custom data retention settings do not carry over to change it. A cache keeps data for a number of hours past deletion, which lets users reach context in workbooks they closed recently. These retention rules belong to Claude for Excel, the Excel add-in. Exceptions to the 30-day deletion are set out in the privacy article "How long do you store my organization's data?"